In the `node:24-alpine3.21` image, the directory `~/.local/bin` is not on PATH, yet that is where the Claude Code installer puts the `claude` command. A GitLab job on this image adds the directory with `export PATH="$HOME/.local/bin:$PATH"` after installing. The earlier commands, in order, are `apk update`, `apk add --no-cache git curl bash` and `curl -fsSL https://claude.ai/install.sh | bash`. All four make up the `before_script` of the quick-setup job for the beta integration Claude Code for GitLab CI/CD.